**Q: Am I right that LlamaParse is pitched at documents where the numbers sit inside charts and tables?**

Yes, that is one of the cases it targets. The LlamaParse plugin's listing in the Claude marketplace says the service is especially helpful for documents containing embedded visuals, and it names charts, images, and tables as examples.

The reason given is accuracy of figures: such visuals "require structured visual parsing to extract accurate numbers." A document whose key values appear in a chart or a table, and not in running paragraphs, fits that description. This is LlamaParse's own account of where it helps, and it sits alongside two other cases, namely complex page layouts and low-quality scans or handwriting.